A catering company's developer is attaching the week's guest counts to an agent that plans ingredient orders. Out of habit from local scripts, the location is written as `data.csv`, relative to wherever the program happens to run.

In Claude Managed Agents, a file reaches a session as an entry in `resources`, and its `mount_path`, the location where the file is mounted, must be absolute. Write `/data.csv`, not `data.csv` or `./data.csv`. With the TypeScript SDK:

```ts
const uploaded = await client.beta.files.upload({ file })
const session = await client.beta.sessions.create({
  /* ... */
  resources: [{ type: 'file', file_id: uploaded.id, mount_path: '/data.csv' }],
})
```

What gets mounted is a session-scoped copy with a different `file_id` from `uploaded.id`. That copy is garbage-collected with the session, and the uploaded original stays until it is deleted with `files.delete(uploaded.id)`.